# Comparing paired events in the Claude Agent SDK

Several hook events in the Claude Agent SDK come in pairs, one on each side of an action. A hook is a callback that the SDK runs when its event fires, and the side that it sits on determines what it is useful for.

**Compaction.** Compaction summarizes the conversation. `PreCompact` fires when compaction is requested, so it can archive the whole transcript ahead of the summary. `PostCompact` fires on completion, so it can log the summary that was generated. The first is in both Python and TypeScript, and the second is in TypeScript alone.

**Model switches.** Both events are TypeScript-only. `PreModelSwitch` sees a requested switch in advance and is able to block it, such as a switch to one particular model. `PostModelSwitch` follows a change of the session's model, automatic fallback included, and can hand Claude model-specific guidance for the model now in use.

**MCP elicitation.** An elicitation is an MCP server's request for user input during a task. In the TypeScript SDK, `Elicitation` fires on the request and lets code supply the response. `ElicitationResult` fires on the user's response and lets code alter or block it before the server receives it. Python has neither event.

**An unpaired contrast.** `MessageDisplay`, also limited to TypeScript, fires after an assistant message with text is complete. It runs one time per message and gets the entire text. Its effect reaches the display only: the text shown can be reformatted while the transcript stays unchanged. `ElicitationResult`, by comparison, affects what the MCP server actually gets.